**Q: I'm new to this and trying to follow Anthropic's "How We Claude Code" workshop. I assumed the planning step has the AI settle on one design and build it as a working app. Is that how it goes?**

No, the planning step asks for several designs, delivered as HTML files. The phase 2 prompt in the workshop sample (`how-we-claude-code/phase-2-planning/PROMPT.MD` in the `cwc-workshops` repository) tells the AI:

```
Explore 4 different designs, and create a set of HTML files with important screens for each.
```

Each of the 4 designs therefore gets its own set of HTML files covering the app's important screens. The workshop README describes the outcome as four divergent visual design directions for the spec, "each rendered as static HTML mockups for side-by-side comparison." The runnable app in the workshop belongs to phase 3, which the README describes as a separate Vite + React todo app.